Matching his card statement against his bills, a physiotherapist named Omar notices that the charge for Claude Max is lower than the total on the invoice. He wants to know which figure should agree with the bank.

The figure to compare is "Amount due". On an invoice for a Claude Pro, Max, or Ultra plan purchased on the web, this line is the invoice total minus any applied balance, and it is what the payment method was charged. An applied balance is a credit already on the account that was used to pay part or all of the invoice.

```
Amount due = invoice total − applied balance
```

Omar's invoice has an "Applied balance" line, so part of the total was covered by credit and only the remainder went to his card. Without an applied balance, the total and the amount due are equal.